Luis, a junior developer at a telehealth startup, keeps pasting the same try/catch block around each Zoom API call he tests. He wants one wrapper that reports which call ran and whether it worked.

The testing and development guide in the Zoom plugin, the partner-built Claude plugin in Anthropic's knowledge-work-plugins repository, provides a JavaScript helper called `testAPICall(name, fn)`:

```javascript
async function testAPICall(name, fn) {
  console.log(`Testing: ${name}`);
  try {
    const result = await fn();
    console.log(`Pass: ${name}`);
    return result;
  } catch (error) {
    console.error(`Fail: ${name}:`, error.message);
    throw error;
  }
}
```

It logs "Testing:" with the label, then awaits the function. On success it logs "Pass" and returns the result, so Luis can use it afterwards. On failure it logs "Fail" along with `error.message` and rethrows the error, so the caller still sees that the call failed.